`CalculateSum`, passed as the input class of a `BetaRunnableTool` in the Claude API's Java SDK (beta tool runner), turns into a tool named `calculate_sum`, because the SDK snake-cases the class name. Its annotated fields `double a` and `double b` become `number` properties, and both appear in `required`. The SDK also sets `"additionalProperties": false` and enables strict tool use with `"strict": true`.

```json
{
  "name": "calculate_sum",
  "description": "Add two numbers together",
  "input_schema": {
    "type": "object",
    "properties": {
      "a": { "description": "First number", "type": "number" },
      "b": { "description": "Second number", "type": "number" }
    },
    "required": ["a", "b"],
    "additionalProperties": false
  },
  "strict": true
}
```